# Worked example: reading a Managed Agents session's usage

A Claude Managed Agents (beta) session object reports cumulative consumption in its `usage` field. This one was fetched after the session went idle, which is when to read the latest totals.

```json
{
  "id": "sesn_01...",
  "status": "idle",
  "usage": {
    "input_tokens": 5000,
    "output_tokens": 3200,
    "cache_read_input_tokens": 20000,
    "cache_creation": {
      "ephemeral_5m_input_tokens": 2000,
      "ephemeral_1h_input_tokens": 0
    },
    "list_cost": {
      "amount": "187",
      "currency": "USD"
    },
    "active_seconds": 342.5,
    "server_tool_use": {
      "web_search_requests": 3,
      "web_fetch_requests": 0
    }
  }
}
```

**Tokens.** Across all model calls in the session, 5,000 input tokens were uncached and 3,200 tokens were output. The 20,000 tokens read from the prompt cache are counted separately in `cache_read_input_tokens`. Under `cache_creation`, tokens are split by cache lifetime: 2,000 went to 5-minute entries and none to 1-hour entries.

**Caching.** Five minutes is the default TTL (time to live) for cache entries. Turns that follow one another inside that window get cache reads, which lower the per-token cost. The price of a cache read varies by model.

**Cost.** The `amount` is a string holding a whole number of cents, so `"187"` in `USD` is $1.87. It prices everything the session has consumed so far at public list rates.

**Server tools.** The counts in `server_tool_use` exist for pricing. Each of the three web searches is priced into the list cost. The zero for `web_fetch_requests` doesn't prove that nothing was fetched, because web fetch has no per-request charge and isn't metered.

**Time.** `active_seconds` records 342.5 seconds of active time.